**Q: We run a mix of Macs, Linux laptops and Windows PCs. I assumed `oauth.autoConnect` would silently connect all of them to our managed MCP server in Claude Desktop. Why are the Mac users still clicking?**

That behavior is expected, because the switch covers Windows only. **Auto-connect** (`oauth.autoConnect`) signs the user in with their Windows account, and it is meant for identity providers that can sign a user in with no prompt on a Windows device. On macOS and Linux, users keep signing in to the server with a click even when the switch is on. For the Windows PCs, the server's **OAuth** setting must be **Bring your own client**, and Claude Desktop must be version 20.10192.0 or later.